A retired bus driver has seen many doctors over forty years and is tired of retelling his medical past each time he asks Claude a health question. He wants Claude to work from the whole story, from his earliest records to his latest ones.

Health Data Avatar (HDA) is a plugin in the Claude marketplace made for this purpose. Its listing says it connects Claude to a user's complete longitudinal health history, meaning the record as it runs over time, so that every important detail is visible. The tagline is "Your complete health history structured for Claude." To set it up, he opens the Health Data Avatar (HDA) page in the Claude marketplace and selects "Add to Claude", which opens in a new tab.